**Q: Does a Messages API request where Claude calls my tools from inside the code execution container fall under HIPAA eligibility?**

It doesn't. That pattern is programmatic tool calling, and on Claude Platform it is not HIPAA eligible. The status applies to `/v1/messages` requests that use the `code_execution` tool, which programmatic tool calling requires at version `code_execution_20260120` or later. The feature is also ineligible for zero data retention (ZDR), because it's built on code execution containers whose data is retained for up to 30 days. On both data handling items, HIPAA and ZDR, the status of programmatic tool calling is "Not eligible."